Even a setup driven by API requests depends on one file from the Claude Console when the goal is a customer-owned Google Cloud Storage bucket for Enterprise Frontier Safeguards, which is in beta. That file is the Terraform file that creates the bucket. Registration comes before it and activation comes after it, both through the Admin API. Teams working in the Console instead also build the bucket using Terraform, then make the connection in the Claude Console.